**Hadn't autocomplete-style AI tools already solved most of the problem for Satispay's junior engineers?**

They had not. Satispay did experiment earlier with autocomplete-style AI coding tools, but according to Anthropic's case study those experiments stayed in pockets and never addressed the gap its engineers faced. Much of the work at the Italian payment network was maintenance and incremental development, so early-career engineers spent more time reading code than writing it. Satispay's Chief Technology Officer, Fabio Rapposelli, put the distinction this way: "A junior engineer facing an unfamiliar service needs help understanding the system, not help finishing a line of code."